OAuth 2.0 client credentials are one kind of credential that a host can use for requests from Claude Code sessions behind the self-hosted Agent Proxy. When such a host answers with repeated 401 errors, there are two things to check. First, confirm that the machine running the proxy reaches the token URL directly. Second, confirm that the client secret is current. The reachability check concerns the proxy's machine, so run it from there.